**`memory_stores` and `memory_versions`: which operations belong where**

`memory_stores` and `memory_versions` cover different layers of Claude Managed Agents memory (beta). The memory store resource itself supports `create`, plus `retrieve`, `update`, `list`, `archive` and `delete`. Version history, the immutable records produced by every change to a memory, has three calls under `memory_versions`: `list`, `retrieve` and `redact`. In Python the version calls are nested beneath the store namespace, as in `client.beta.memory_stores.memory_versions.list()`, while a store-level call looks like `client.beta.memory_stores.archive()`.